Step-down-on-pass is the move in Claude's model × effort cost walk that follows a promotion: once a tier-and-effort cell becomes the incumbent, the cheapest passing cell so far, the search drops a tier and probes only cells projected to cost less. Replayed on a measured frontier-hard eval, this leads to the mid tier at low effort. The actual migration program skipped that cell, although its projected cost was lower than the cells the program did pay to run.